Mei has an ordinary C# method that looks up a forecast, and she wants Claude to be able to call it. She has started drafting a separate text file that explains the method and its inputs.

With the C# SDK for the Model Context Protocol (NuGet package `ModelContextProtocol`), those explanations go on the code itself. A tool, meaning a function the model can call with user approval, is a method marked `[McpServerTool, Description("...")]`, and each input parameter gets its own `[Description("...")]`. The forecast tool in the MCP tutorial's weather server is declared this way:

```csharp
[McpServerTool, Description("Get weather forecast for a location.")]
public static async Task<string> GetForecast(
    HttpClient client,
    [Description("Latitude of the location.")] double latitude,
    [Description("Longitude of the location.")] double longitude)
```

The method sits in a class marked `[McpServerToolType]`, and the file imports `ModelContextProtocol.Server` and `System.ComponentModel`. Mei moves her notes into these attributes and deletes the text file.